**Four questions about paying for on-demand compaction**

These answers cover on-demand compaction on the Claude Messages API, a beta behind the `compact-2026-09-04` header. You send the conversation with `"compaction": {"type": "summarize"}` and receive one signed `compaction` block, which then replaces the messages it summarizes.

*Is the summary free, given that no reply comes back?*
No. The call in which Claude writes the summary is billed like any other request and is subject to rate limits in the same way. It appears in `usage.iterations` as the `compaction` entry.

*Then why does the response show zero tokens?*
The top-level `input_tokens` and `output_tokens` are zero because no reply was generated. A conversation's real consumption is the sum across `usage.iterations`, so build totals from that list instead.

*Do I pay for compaction again each time I resend the block?*
No. Including the block in later requests adds no compaction cost.

*Can prompt caching cover the summary?*
Yes. Put `cache_control` on the `compaction` block, and the cache breakpoint lands after the summary.

*One follow-up: must the user wait for the summary, and must every turn be summarized?*
The basic loop has two variations. Compaction in the background lets the conversation carry on while the summary is being written. Compaction that keeps recent turns leaves the last turns word for word. You can use both at once. If you adopt either one and also send thinking blocks back to the API, follow Anthropic's guidance on compaction and preserved thinking.